Four engineers are prototyping a replacement build system. They want Claude to know the company's general conventions, but their half-finished conventions change daily and shouldn't turn up as answers when other teams ask questions.

A private Slack channel gives them both. Claude Tag (Claude working in Slack, on Team and Enterprise plans) keeps a shared workspace memory that public channels can add to. In a private channel it still reads that shared memory, so the engineers benefit from what was saved elsewhere. It writes only to the private channel's own store, and nothing it learns there leaks into the shared pool.

Direct messages and other workspaces keep their memory separate in any case. The engineers should start in the private channel from the beginning, since changing a channel between public and private doesn't move what has already been saved.